Three steps let a platform serve Claude to someone it isn't giving Enterprise Frontier Safeguards (EFS) or zero data retention (ZDR), or who isn't eligible for EFS. First, make sure a user profile exists, creating one when needed. Second, don't mark that profile as eligible. Third, attach the profile's ID to the requests and route them through the workspace without EFS. Anyone handled this way is called a customer without EFS. People currently on EFS are an exception, since moving a customer's traffic off EFS has its own procedure.